**The same agent, different reach depending on who called it**

A research helper may fetch `news.example.com` without trouble in one thread and be refused in another, with no change to its definition. In a Claude Managed Agents (beta) multiagent session this happens when an intermediate agent that called the helper blocks that host or leaves it out of its allow list. An agent from the `predefined_agents` list of `subagents` must satisfy the `allowed_domains` and `blocked_domains` of every calling agent, together with its own lists and the current lists of the session's agent, on both `web_search` and `web_fetch`.